# How to have Claude extend an existing Claude Code mod

A mod is a Claude Code plugin with an entry file, the hooks module, whose JavaScript or TypeScript functions Claude Code calls when events happen. Mods need Claude Code v2.1.287 or later. These steps add a command to `first-mod`, a mod that counts tool calls and reports the count through `/tally`.

**1. Start the session on the mod's directory.** The `--plugin-dir` flag makes what Claude writes load in the same session:

```bash
claude --plugin-dir ./first-mod
```

**2. Ask for the change** in plain words, such as `add a /tally-reset command to this mod that sets the tally back to zero`.

**3. Approve the edits.** Claude Code treats a directory loaded with `--plugin-dir` as a protected path. In the `default` and `acceptEdits` permission modes, you are asked about each edit Claude makes to the mod.

**4. Let Claude finish its turn.** Claude edits the hooks module, runs `claude plugin validate`, and fixes what validation reports. The mod reloads when the turn ends, so `/tally-reset` is ready to try as soon as Claude finishes.

**5. Check the result from your shell.** You can run the validator yourself:

```bash
claude plugin validate ./first-mod
```

The command starts no session and runs none of the mod's code. It checks the manifest, applies the static analysis that Claude Code uses at load time, and prints `✔ Validation passed` on success.

Read two lines of its output. The `hooks:` line names each event the module handles, with any filter in braces, as in `command.run{command=tally}`. The `calls:` line names the mods API methods in use, as in `$.command.register, $.ui.invalidate`. Claude Code won't call a hook whose event is absent from the `hooks:` lines.